**How a Claude Approvals classifier's comment or label reaches a pull request**

When a custom classifier's comment, label, or added reviewer appears on a pull request, the classifier's session did not write it to GitHub itself. The run noted the request, and Claude Approvals carried it out once the run was over. This path exists where the `tools` list in the classifier's `def.yml` includes an entry that writes. It works this way because a `repo/` classifier's session holds read-only GitHub access. Claude Approvals is available in public beta on Team and Enterprise plans.